**Q: I'm new to regulatory work and I don't know any special search syntax. My understanding is that with the Cortellis connector for Claude I can just ask in ordinary words and get an answer with references. Have I got that right?**

Yes, that matches how the Claude marketplace listing describes it. The Cortellis Regulatory MCP, Insira's connector listed as Cortellis Regulatory Intelligence, lets users ask natural language questions, meaning questions phrased in everyday wording. According to the listing, what comes back are "accurate, referenced answers supported by authoritative regulatory sources". Accuracy is the listing's claim about the connector, and so is the statement that the answers carry references and rest on authoritative regulatory material. The connector draws on Insira's global regulatory content.